**Ten active at most**

Ten is the number to plan around when deciding how many routes into private networks an organization will set up on Claude Platform. The count covers active tunnels and is an organization-level figure, even though every tunnel is created within a particular workspace in the Claude Console. This ceiling of 10 applies to MCP tunnels, the research preview feature for reaching privately running MCP servers.